# Worked example: from a one-off review to a saved Claude Code workflow

Mira uses the Claude Code CLI in manual permission mode. She wants a dynamic workflow, a script Claude writes to coordinate many subagents, for reviewing a pull request.

**Preparing.** Subagents spawned by a workflow follow her permission rules. Since the run will be long, she first adds the tools they need to her allow rules so that prompts don't interrupt it.

**Asking.**

```text
use a workflow to review every file changed in this PR for correctness issues, then merge the per-file findings into one ranked summary
```

**Approving.** The approval prompt lists the planned phases. Mira picks **View raw script** to read it before deciding, and `Ctrl+G` would have opened it in her editor. She could cancel with **No**. She selects **Yes, run it**, presses `Tab` to add a comment (also possible on **No**), and the run starts. The fourth option, **Yes, and don't ask again for `<name>` in `<path>`**, is missing, because Claude wrote this script for the task at hand.

**Saving.** The summary is useful, and she reviews every branch this way. She runs `/workflows`, selects the run, presses `s`, uses Tab to switch to the save location she wants, and confirms with Enter. Suppose the saved name is `branch-review`.

**Rerunning.** In a later session she types:

```text
/branch-review
```

The same orchestration is used. Because this is now a saved workflow run by name, the prompt includes **Yes, and don't ask again**, as it would for a bundled or plugin workflow. Choosing it starts the run and removes the prompt for `branch-review` in this project. Other workflows still prompt on each run in manual mode.